Fatima has four class periods, one shared computer cart and a school policy on AI use. Her first attempt at planning with an AI assistant mentioned none of this, and the suggestions assumed a full semester.

The "Mapping Your Teaching Context" exercise in Claude Academy's course on teaching AI Fluency lists what to tell the AI, whether Claude or another assistant. Fatima begins by explaining that she is an educator preparing to teach the AI Fluency Framework. She shares essential information about her teaching situation and course details. She describes her students' backgrounds, their typical experience with AI and their motivations for learning, and she must protect their personal data while doing so. Finally, she discusses specific constraints such as limited class time, technology access or institutional policies, which is where the four periods, the cart and the policy belong.